**The `call_tool` method of a Python MCP client class**

`call_tool`, defined on a custom Python MCP client class, executes a specific tool on the Model Context Protocol (MCP) server. It takes `tool_name`, a string, and `tool_input`, a dictionary of input parameters provided by Claude. Both are passed to `call_tool` on the session, the MCP Python SDK's connection to the server, and the result is returned as `types.CallToolResult | None`.

```python
async def call_tool(
    self, tool_name: str, tool_input: dict
) -> types.CallToolResult | None:
    return await self.session().call_tool(tool_name, tool_input)
```